The `performance-report` skill in Anthropic's Marketing plugin ranks its recommendations with a 2x2 matrix that sets impact against effort. A high-impact, low-effort item is marked "Do first". A high-impact item that takes high effort is marked "Plan for next sprint". Low impact with low effort earns "Do if time allows", and low impact with high effort is marked "Deprioritize".